On Claude.ai, the user's qualitative feedback is what Claude concentrates on when evaluating a skill under development. The cause is the absence of subagents there. Without them, the baseline comparisons that numerical benchmarks depend on lose their meaning, and a blind A/B comparison of two outputs can't be run at all. Both quantitative benchmarking and blind comparison are therefore marked to be skipped in the Claude.ai instructions of skill-creator, a skill in the anthropics/claude-plugins-official repository.